With `initial_events`, a CreateSession request in Claude Managed Agents (beta) carries the first user message and starts the agent loop in the same call. The array is optional, holds up to 50 events, and accepts only `user.message` and `user.define_outcome`. An optional `title` string, `metadata` key-value pairs and `async_tools` can share the body:

```json
{
  "agent": "agent_abc123",
  "environment_id": "env_abc123",
  "title": "Auth review",
  "async_tools": { "type": "enabled" },
  "initial_events": [
    { "type": "user.message", "content": [{ "type": "text", "text": "Review the auth module." }] }
  ],
  "metadata": { "key": "value" }
}
```